When the callback from `auth.claude.com` reaches a back end, the server has to find the `state`, `nonce` and code verifier it saved for that browser, so the cookie pointing to them must be included in the redirected request. Developers using Sign in with Claude, a Claude Platform beta, can give this job to a dedicated cookie and keep their primary session cookie `Strict`. Whichever cookie does the job is set to `SameSite=Lax`.